**`left_click` and its optional `coordinate`**

`left_click`, a member tool of Claude Platform's computer use toolset (`computer_toolset_20260801`), takes a `coordinate` input that is optional. When the input is missing, the click belongs at the current cursor position. A Python handler should therefore read it with `tool_input.get("coordinate")`, where `tool_input` is the `tool_use` block's `input`, and handle `None`. The placeholder functions below return text describing the click.

```python
def click(coordinate=None):
    if coordinate is None:
        return "clicked at current cursor"
    x, y = coordinate
    return f"clicked at ({x}, {y})"


def handle_left_click(tool_input):
    return click(tool_input.get("coordinate"))
```